Switching a team's Claude Code traffic between providers, such as from Anthropic's API to Amazon Bedrock, Google Cloud's Agent Platform or Microsoft Foundry, can be done with no changes on developer machines. The condition is that Claude Code runs through a gateway (an organization-run proxy in front of the provider) exposing a single Anthropic-format endpoint. Claude apps gateway qualifies, and so does another gateway built with such an endpoint.